`{"type": "adaptive"}` is the `thinking` value to use for extended thinking in the Claude API on Fable / Mythos 5/5.1/5.2, Opus 4.6+ and Sonnet 4.6+. It takes the place of a fixed budget set through `budget_tokens`. That field is deprecated on Opus 4.6 and Sonnet 4.6. It is removed on Fable / Mythos 5/5.1/5.2, Opus 4.7+ and Sonnet 5+, where sending it returns a 400. A Python SDK example follows.

```python
response = client.messages.create(
    model="claude-opus-5-6",
    max_tokens=16000,
    thinking={"type": "adaptive"},
    messages=[{"role": "user", "content": "Plan a three-step database migration."}]
)
```